Adjusters at a claims office click "draft memo" and then watch a blank panel long enough to think the app froze. The developer uses Sonnet 5.5 on the Claude API and wants words to appear at once.

The setting to try is `thinking: {"type": "between_tools"}`, which skips Sonnet 5.5's up-front thinking and works only at `high` effort or below. In the Claude Cookbook's memo test, published November 2, 2026, on Sonnet 5.5 at `high` effort, `between_tools` put text on screen in 0.5s versus 15.8s with adaptive thinking. It also finished 10.7 seconds sooner, in 23.2s versus 33.9s. Accuracy suffered: only 3 of 5 decisions were right, versus 5 of 5.

The setting can limit time to first token (TTFT) and time to last token (TTLT) on reasoning-heavy tasks that a user waits on, provided the developer checks accuracy on the office's own evals.